**Moving to another Google Cloud project after sign-in**

Kwame, a consultant, finished an engagement and now has to use a different client's Google Cloud project in another region. Claude Code is still signed in with the old details, and he's about to edit his settings file by hand.

Claude Code has a command for this. Once signed in through Google Cloud's Agent Platform, formerly Vertex AI, he can run the following at any time:

```
/setup-vertex
```

The command reopens the Agent Platform wizard, where he can change his credentials, project, region, or model pins. The step for pinning models begins with the models he currently has pinned, so he can review the existing choices and adjust the ones that should differ for the new project.